A code-review service built on Claude has signed a new client, a game studio. The onboarding engineer needs to know whether this studio may have its retained prompts and responses stored in the service's own Google Cloud bucket, and her only plan so far is to guess from the sales notes.

Enterprise Frontier Safeguards (EFS), in beta on Claude Models on Google Cloud (Google managed), has a defined check for this. A platform, meaning a company that serves Claude to its own end customers, downloads Anthropic's eligibility list and matches the end customer against it.

She should keep the list's ID, which starts with `elst_`. It is passed later as `eligibility_list_id` when the studio's user profile is created and marked as eligible. If the studio doesn't appear on the list, the next step is to ask the Anthropic account team.